To change the name, model, system prompt or tools of a Claude Managed Agents agent that already exists on Amazon Bedrock, send a POST request to the agent's own URL. That URL combines the regional host `https://bedrock.$AWS_REGION.amazonaws.com` with the path `/anthropic/v1/agents/{agent_id}`, and the agent's unique identifier goes in place of `{agent_id}`. The response body is the agent itself, typed as `BetaManagedAgentsBedrockAgent`. This operation of the beta Managed Agents API is named Update Agent.